**Where do I see which of our GitHub organizations are hooked up to Claude? And is there a separate list for Claude Code versus the other products?**

On Team and Enterprise plans, go to **Organization settings > Git providers**, at claude.ai/admin-settings/source-control. That page shows the GitHub organizations linked through the Claude GitHub App.

There's one set of links, which Claude Code, Claude Tag, and Claude Security all share. Access to the page is limited: you need either an Owner role or the Claude Ship Admin permission in your Claude organization. If you hold neither, ask someone who does to check the list for you.